**I've got the token for my MCP tunnel on Claude Platform. That's the only secret the containers need, right?**

The token is one of two credentials. At runtime the tunnel stack, meaning the proxy and cloudflared containers in your network, needs both of these:

1. The tunnel token, which authenticates cloudflared's outbound connection.
2. A server certificate signed by a certificate authority (CA) registered on the tunnel. The proxy presents it during the inner TLS handshake with Anthropic's back end.

You can supply them in two ways. With programmatic access, a setup component fetches the token and generates the certificate. In manual mode, you obtain both and pass them to the stack as secrets. MCP tunnels are in research preview.